# Who Handles What During Claude for Government Organization Setup

An organization owner working in the Claude for Government organization setup wizard controls some items directly and depends on others for the rest. This guide sorts common needs by who is responsible.

| What you need | Where it is handled |
|---|---|
| Single sign-on and provisioning | Your tenant administrator configures them; the wizard does not |
| Members showing up in the organization | They sign in through the tenant's identity provider, and the tenant administrator's routing rules must send them to your organization |
| Seats | Allocated outside the wizard |
| Credits | Anthropic adds them to the billing account your organization draws from |
| Letting members sign in to a product | You turn on its switch in the **Products** step |
| A product whose switch is disabled | It is not available, and a note says to contact Anthropic |

**Act yourself** when the goal is to open a Claude product to your members. The Products step covers the applications they sign in to, such as Claude Desktop, Claude Code, and Claude for Microsoft 365.

**Look to the tenant administrator** when sign-on or routing is the question. The tenant administrator also limits your product choices: switching a product on permits sign-in unless that administrator has turned the product off for the whole tenant.

**Read the status** when seats or credits are the question. The **Seats & credits** step has nothing for you to submit. It displays checks from the Readiness page, one per line, and every line identifies who it is waiting on.